To drop only Web Search from Claude Desktop on third-party (3P) without editing JSON, an administrator can use a toggle instead of typing a `disabledBuiltinTools` entry. Open **Capabilities** in the Enterprise Admin Console and switch off **Web search**. The in-app configuration window offers the same switch on its own **Capabilities** page, provided the app is version 20.10192.0 or later. In either place, the switch records the change by putting `WebSearch` into `disabledBuiltinTools`.